**Running an SSH remote session on credentials that live on the host**

Some AWS and Google credential kinds work in an SSH remote session without Claude Desktop on third-party (3P) handing anything to the remote machine. Instead, Claude Code on the host uses credentials stored there, which each user prepares once per host from a terminal on it. This arrangement is called sign-in on the host with AWS or Google. It is available from Claude Desktop 20.12914.0 on Linux and macOS hosts. In earlier versions, an Amazon Bedrock named profile is the only host sign-in that works.